**Protected file (Claude Approvals)**

A protected file is the Claude Approvals term for a file that controls how pull requests are reviewed. Editing one can weaken the review of later pull requests. The list is built in:

* Policy and classifier files: every policy file, and everything under `.claude/classifiers/`
* Review instructions: `REVIEW.md` at the repository's root
* Git files: `.gitmodules`, `.gitattributes`, symlinks, and submodule pointers
* Code owners: any file named `CODEOWNERS`